**Q: Exporter, provider, propagator, client... I keep losing track of what comes first. Could someone lay out the steps in order for printing Anthropic Go SDK spans to the console?**

Build from the exporter outward, and create the client last:

```go
exporter, err := stdouttrace.New(stdouttrace.WithPrettyPrint())
if err != nil {
    panic(err)
}
provider := sdktrace.NewTracerProvider(sdktrace.WithSyncer(exporter))
defer provider.Shutdown(ctx)
otel.SetTracerProvider(provider)
otel.SetTextMapPropagator(propagation.TraceContext{})

client := anthropic.NewClient()
```

The exporter prints each span to the console, and you check its error straight away. The OpenTelemetry tracer provider wraps the exporter through `sdktrace.WithSyncer`, and its shutdown is deferred. Next come the two registrations. The propagator is needed because OpenTelemetry for Go registers none by default; without it the SDK sends no `traceparent` header and Claude API spans cannot join the trace. Then `anthropic.NewClient()` creates the client.